A postdoc, Tomás, has a list of ten chores he would like Claude to take over, from formatting tables to judging whether a hypothesis is right. He doesn't know which ones are worth writing instructions for.

Claude Academy's AI Fluency for Scientists (beta) course offers a test for scoping a Claude skill, meaning written instructions that Claude opens when a job matches them. A well-scoped skill has three qualities. It is useful: it does something Tomás needs, and needs often. It makes good use of AI strengths such as reading, sorting, reshaping and drafting. And it is verifiable: he can check whether the output is correct.

Running his list through those three questions, Tomás keeps the frequent reshaping jobs whose results he can compare against the originals, and sets aside the ones he rarely does or couldn't check.